Replacing an already deployed Claude Office add-in calls for a new version number, since Microsoft 365 Admin Center silently ignores a manifest re-uploaded with the same version. The part to change is the fourth segment of `<Version>`, bumped past the last deployed value. No such edit is needed on a first deployment, which can keep the template's version. To tell the two cases apart, Claude is instructed to ask whether the new `manifest.xml` replaces an existing deployment, after the script has written the file. That instruction is part of the `/claude-for-msft-365-install:manifest` command in the claude-for-msft-365-install plugin.